During one rough week, Tomás, an account manager at a booking platform, has to report a late release, a cancelled feature and a service failure, and then answer an angry formal complaint. All four messages are difficult, and he is unsure how they should differ in voice.

The tone spectrum in the `/draft-response` skill of Anthropic's customer-support plugin gives each situation a tone and spells out its characteristics. Delayed delivery takes the Accountable tone: honest, apologetic, action-oriented and specific. Bad news takes the Candid tone: direct, empathetic, solution-oriented and respectful. An issue or outage takes the Urgent tone: immediate, transparent, actionable and reassuring. An escalation takes the Executive tone: composed, ownership-taking, plan-presenting and confident.

When Tomás describes each situation after `/draft-response`, Claude identifies the situation type and later checks that the tone matches it.